**My understanding is that RAINN can be reached on Signal and WhatsApp without giving a name, and that Telegram wasn't live yet when its CTO spoke with Anthropic. Is that right?**

Yes, that matches what CTO William Bondurant said in Anthropic's customer Q&A. RAINN, the Rape, Abuse & Incest National Network, expanded from its traditional phone, online and text hotline to encrypted messaging platforms. Bondurant said RAINN had been adding ways for survivors to reach it through Signal and WhatsApp, and he described Telegram as "coming soon." On identity, he was explicit: "You don't have to give us any information about who you are."